INC-142, the fictional worked incident in the deploy-rollout triage reference of Anthropic's On-Call Kit, was a deploy-status webhook whose calls were rejected with 403 because they arrived under a forwarding proxy's identity. The fix was a grant for the proxy's identity, deliberately scoped to the single webhook path. The reference stresses that "the narrow scope is a security decision, not a convenience."